**Q: When guideline generation finishes in the Brand Voice plugin, I'd expect a short recap with counts and highlights. Is that what Claude is told to give?**

Yes, a summary of key findings is part of the workflow. When presenting results, the guideline-generation skill in Tribe AI's Brand Voice plugin for Claude Cowork tells Claude to report three things. The first is the total number of sections generated, with a confidence breakdown; each section is scored high, medium or low confidence. The second is the strongest voice attribute and the most effective message. The third is the number of open questions, if any, meaning the ambiguities that could not be resolved and need your decision or confirmation.